**Switching an image from inline data to a link**

When a developer moves a picture from inline encoding to a web address in a Claude Messages API request, the set of keys changes along with the value of `type`. Following Anthropic's Python vision example, `media_type` and `data` drop out and `url` comes in:

```python
# image_data holds the base64-encoded image string
before = {"type": "base64", "media_type": "image/jpeg", "data": image_data}
after = {
    "type": "url",
    "url": "https://platform.claude.com/docs/images/vision-example.jpg",
}
```

Three keys become two. Either dictionary is the value of the `source` field in a content block whose own `type` is `"image"`.